**`computer_toolset_20260801`: the computer use path for Claude Opus 5.6**

`computer_toolset_20260801` is the toolset that computer use code on Amazon Bedrock has to adopt for Claude Opus 5.6. It takes over from the `computer_20251124` tool, which Claude Opus 5.5 accepts on Amazon Bedrock and which Claude Opus 5.6 rejects with a 400 error.

```text
computer_20251124  ->  computer_toolset_20260801
```

Changing the identifier is only part of the migration, since the agent loop needs updating as well.